**Q: Our Claude apps gateway stopped starting after I put `$packageManagers` in `coworkEgressAllowedHosts`. Should I just rename the key?**

That entry is the cause. A Claude apps gateway doesn't start if its configuration uses object entries or `$packageManagers` under `coworkEgressAllowedHosts`, the earlier name of the egress allowlist key for Claude Desktop on third-party (3P).

Under `allowedEgressHosts`, the gateway starts with a warning and passes the entries on. Check your app versions before renaming, though. Claude Desktop versions before 19.28495.0 ignore that name and treat the list as unset. On those versions, shell commands in the sandbox and Web Fetch in the Claude tab reach no host, while nothing limits which sites Claude opens in the built-in browser. Objects and `$packageManagers` themselves need Claude Desktop 20.3155.0 or later.